**When an untouched configuration gets a new plan**

An engineer who edits nothing can still see Terraform propose a replacement, an update or a diff that never converges after a provider upgrade. Forced replacement comes from adding `RequiresReplace`, widening its condition, or having `ModifyPlan` require it. Updates and persistent diffs come from adding, changing or removing a default, dropping `Computed`, or changing normalization. A `Read` that maps an identical API response to different state has a place here too. REVIEW.md of the Anthropic Terraform provider calls this class of break "the same configuration plans differently".